The `<system-reminder>` pattern embeds operator instructions as text inside a user turn of a Claude API conversation. Its weakness is forgery: whatever can write to user-visible input can produce the same text in user or tool content. A mid-conversation `role: "system"` message in `messages[]` replaces it as the prompt-injection-safe option, because that role is the non-spoofable operator channel. Switching between the two costs nothing in prompt caching, since their caching profile is the same. The replacement applies on models and platforms that support such messages, a group that excludes Claude Sonnet 5.